**I added a tool to my MCP server and the client got no heads-up. What has to be true on each side?**

One condition belongs to the client and one to the server. In Model Context Protocol (MCP) version 2026-07-28, `notifications/tools/list_changed` goes only to clients that put `"toolsListChanged": true` in the `notifications` filter of their `subscriptions/listen` request. It is also available only from servers that declared `"listChanged": true` in their tools capability.

The two names are similar and easy to swap: `toolsListChanged` is the client's filter key, while `listChanged` is the server's capability flag. Check both first. If each is set correctly and a message still went missing, remember that MCP notifications are best effort, particularly across transport reconnects, which is why clients should poll as well.